A freelance web developer named Jules serves several clients and keeps many Claude conversations in VS Code. The names no longer tell him which is which, client work is mixed together, and he forgets which replies he meant to revisit.

From version 2.1.257, the Claude Code VS Code extension includes three commands that act on the session in the active Claude tab:

* **Rename Session Tab** renames that session.
* **Add Session Tab to Group** adds it to a session group that you pick or create.
* **Mark Session as Unread** marks it as unread in the sessions list.

Jules switches to the tab about a bakery's checkout page, renames it, adds it to a new group for that client, and marks it unread for tomorrow. None of the three commands has a keyboard shortcut, and each affects the active Claude tab, so he selects the right tab first.